**Channel notes and workspace notes in Claude Tag**

Claude Tag keeps two kinds of notes in a Slack workspace. Channel notes hold what applies to a single channel: its conventions, who owns what, and decisions made there. Claude reads them while working in that channel. Workspace notes hold what applies across the workspace, such as organization-wide conventions. Claude can add to them from any public channel and reads them in every channel of the workspace, including private ones. A workspace note saved while working in #data-eng is available in #analytics, whereas a #data-eng channel note stays in #data-eng.